A user who could not follow arguments about base rates, meaning how common something is in a population, uploaded hiring data and came away with three tools. A simulator let them change base rate, test accuracy and specificity and watch the ratio of true to false positives shift. A single-page concept map pointed to connected topics. A three-tab spreadsheet covered stage-by-stage base rates, an audit of interview criteria and a decision framework. Claude Opus 5.5 built these in Claude Academy's Bayesian reasoning example, where the simulator is the base rate explorer and the spreadsheet is `signal-audit-workbook.xlsx`.